A developer watching his agent calls notices that a proof was rejected after only two checkers ran, though he expected five. He suspects a bug.

It is intended behavior in the math-olympiad skill from `anthropics/claude-plugins-official`. The skill votes on a proof with up to 5 verifier agents and uses a "pigeonhole early exit": it stops launching verifiers once the outcome is decided. The rules are:

- With 2 HOLE FOUND verdicts, the proof is refuted, which saves the remaining 3 calls.
- With 4 HOLDS verdicts, the proof is confirmed, which saves the 5th call.
- After 3 verifiers with 2 HOLDS and 1 HOLE, the outcome is undecided, so 2 more are launched.
- After 3 verifiers with 3 HOLDS and 0 HOLE, 1 more is launched, since the vote could still reach 4-1.